Deleting a resource block ends the safeguard given by Terraform's `lifecycle { prevent_destroy = true }`, but a protected resource of the Anthropic Terraform provider, such as an `anthropic_skill`, remains protected afterward. The provider takes its setting from state, where the value outlasts the block. That setting is `deletion_protection`. Because state is where it is read, disabling it and destroying the resource can't be combined in one apply: protection has to be turned off in an earlier one.